**Q: Oops. I revoked the wrong App Attest integration in the Claude Console and it was our live app. How do I undo that?**

You can't, because revoking an app integration is permanent. Its tokens are revoked, and devices can't get new ones through it.

Restoring access to the Claude API takes a replacement. At `platform.claude.com/keys/app-integrations`, click **Create app integration** and enter a name, a workspace, your Apple Developer Team ID and your bundle IDs. Copy the new client ID (`clid_...`) from the integration's **Overview** tab, then update your iOS or macOS app to pass it to `.appAttest(clientID:)` in the Claude for Foundation Models Swift package, which is in beta.